Picture a user sending a follow-up question while a lengthy tool call is still in progress. For the agent to reply and make progress during that wait, a Claude Managed Agents beta session needs async tools. You configure them at session creation by passing `async_tools`. The client's part of the arrangement is to watch the session's events and respond to every call when its event shows up.